**Never seen `schema_enforcement_failed` in weeks of running strict tools. Can I skip writing a handler for it?**

Write one, even though the stop reason is rare. With strict tool use (`strict: true`) on the Claude API, a call might fail to match its schema or might name a client tool that the request doesn't include. On models later than Claude 5.5, the response can then come back with fewer tool calls than expected and no error, and in rare cases it stops with `schema_enforcement_failed`.

The handler is short: discard the response, and execute none of the tool calls in it, however valid some of them look. Strict mode's guarantees about `input` and `name` hold when the stop reason is `tool_use`, and this response has a different one.